**How an Anthropic marketplace appears on a 3P device**

An administrator of Claude Desktop on third-party (3P) might find an Anthropic plugin marketplace on a device where the organization never provisioned one. The desktop app isn't responsible, because on a third-party install it adds none of Anthropic's marketplaces. A user's first launch of Claude Code in a terminal explains it: at that point Claude Code adds Anthropic's official marketplace.